# How to check a Claude Code mod before you open a session

Two shell commands help diagnose a Claude Code mod, the hooks module that a plugin loads, and neither needs a session.

**Step 1: check the mod's files.** Pass the mod's directory to `claude plugin validate`:

```shell
claude plugin validate ./first-mod
```

This looks at what Claude Code reads from those files, and it catches a bad manifest or a module that Claude Code can't read.

**Step 2: check whether your setup allows mods.** Move to a directory that holds no mod and run the command below. Nothing has to be installed first.

```shell
claude plugin test
```

**Step 3: read the message.**

- `no hooks module to load` is the good result. Mods can load, and the command simply found nothing to test in that directory.
- `hooks modules are turned off here` points to a setting that blocks your mods. It is either `disableAllHooks` in your own settings or your organization's policy.
- `hooks modules are turned off in this process: the rollout switch served off` says that Anthropic has turned installed mods off remotely.
- `hooks modules are turned off in this process: the rollout switch was saved off by an earlier session` says that the command relied on a value stored by an earlier session, which may be stale. Launch `claude` once so the value refreshes, and then repeat the test.

**Step 4: allow for the blind spot.** An organization can set `allowManagedModsOnly` so that only its own mods are permitted. `claude plugin test` does not report that setting. When it is in force, Claude Code refuses a mod that you install and gives a message with the reason.